**Does Terraform undo it when a federation rule gets disabled in a workspace outside of my config? And can I find out who did it?**

It does, if an `anthropic_federation_rule_workspace` resource names that workspace. The Anthropic Terraform provider shows the change in the next `terraform plan`, and the next `terraform apply` enables the rule in that workspace again. For the audit question, use the Compliance API, which records the change along with who made it.

One condition alters what the change means. While the rule's `applies_to_all_workspaces` is `true`, the rule is enabled in every workspace no matter what, so a disable like this only edits the rule's `workspace_ids` list.